Someone who wants a contract checked for risky terms can upload it and ask Claude to flag anything that looks risky. An attorney's second opinion is available if the person wants it: Claude can escalate directly to the same Rocket Lawyer attorney that the person is matched with. Both steps are described in the Claude marketplace listing for the Rocket Lawyer plugin.